**C# client, Claude Messages API: I paid for a full response's worth of tokens and got no answer text. What happened, and what are my fixes?**

Most likely thinking consumed the whole limit. Claude's reasoning counts toward `max_tokens`, and a long stretch of it can exhaust that allowance before the answer starts. The field is `MaxTokens` in C# and Go, `maxTokens` in PHP, and `.maxTokens()` in Java.

Two fixes prevent it. Raise the limit so that reasoning and answer both fit, or lower effort, the setting for how readily and how deeply Claude thinks. There is also a way to carry on from the cut-off: Resumable Messages let Claude continue the same reasoning in another request. That feature is in beta.